A developer at an e-learning company grades practice essays in bulk submissions. His data-flow diagram shows those submissions bypassing Anthropic's storage and landing in front of the company's own review team, because the Claude Platform workspace uses Enterprise Frontier Safeguards (EFS), the offering for bringing your own storage and doing your own review.

Both arrows are wrong for the Batch API. Anthropic stores batches whether Anthropic Human Review (review of automated safety findings by a small Anthropic team) is on or off. That includes EFS workspaces, which always have it off. In an EFS workspace, the organization's own team can't review batch requests.

The corrected diagram shows batches stored by Anthropic and no review path to the in-house team. If the organization had a Legacy Zero Data Retention (ZDR) arrangement, the Batch API wouldn't be usable from this workspace at all.